A marketing director at a logistics firm is about to delegate planning to a new hire and wants to know what the finished document will contain before she agrees to review it. The hire plans to run `/campaign-plan` from Anthropic's Marketing plugin.

The campaign-plan skill produces a brief with ten sections, in this order:

1. Campaign Overview
2. Target Audience
3. Key Messages
4. Channel Strategy
5. Content Calendar
6. Content Pieces Needed
7. Success Metrics
8. Budget Allocation
9. Risks and Mitigations
10. Next Steps

Section eight is conditional: Budget Allocation is included only if a budget was provided. The opening Campaign Overview suggests a campaign name, gives a one-sentence summary, states the primary objective with a specific, measurable goal, and adds secondary objectives if applicable. The director can use the list as her review checklist.